Engineers from Anthropic, Defakto, Okta, OpenAI, and Ping Identity jointly wrote a proposal for giving agents a traceable identity and scoped access to tools and systems. They built on OAuth, the standard that most apps already use for granting access, and the work is proposed as an IETF draft. The proposal is named Workload Authorization Grant (WAG), and Anthropic announced support for it on December 8, 2026.